**Q: Our remote MCP server is going to use OAuth. Anything extra to implement before we deploy?**

One item on the deployment checklist in the `build-mcp-server` skill (Anthropic's `mcp-server-dev` plugin) applies to this case. If a remote streamable-HTTP MCP server uses OAuth, it needs a CIMD or DCR endpoint implemented. CIMD and DCR are the auth flows that the plugin's reference files cover, and the checklist asks for one or the other. The details are in the skill's `auth.md` reference. The item is conditional, so it does not apply to a server that does not use OAuth. The checklist's rule on secrets holds either way: read them from environment variables and never hardcode them.